The income statement template of the `financial-statements` skill, in Anthropic's finance plugin, includes three margin percentages. Gross margin appears under gross profit, operating margin under operating income (loss), and net margin under net income (loss). Each margin is shown for the current period and the prior period. The gross margin line, for instance:

```
GROSS PROFIT                  $XX,XXX    $XX,XXX    $X,XXX     X.X%       $XX,XXX   $X,XXX
  Gross Margin                XX.X%      XX.X%
```